The Claude Academy connector gives Claude 4 tools for working with Anthropic's free learning site at academy.claude.com: `search_academy`, `get_content`, `list_content`, and `show_content`. All four are read-only. They respectively search the material, return an item's text, list what's published, and show a single item. The content they reach is in English.